`tokens` is the object in each `model_breakdown` entry of the Claude Code Usage Report that breaks down one model's token usage. It has four numeric members. `cache_creation`, `cache_read` and `input` count tokens that the model consumed, and `output` counts tokens that it generated. The report is returned by the beta Claude API endpoint `GET /v1/organizations/usage_report/claude_code`, whose example shows these counts for `claude-opus-5-5`:

```json
"tokens": {
  "cache_creation": 2340,
  "cache_read": 8790,
  "input": 45230,
  "output": 12450
}
```